**Worked example: an org chart image becomes JSON with Claude**

Suppose you have a JPEG of an org chart and need the reporting lines as data. Claude can convert unstructured information in an image into structured JSON, and the Claude Cookbook transcription recipe (published March 3, 2024) does exactly this with the Anthropic Python SDK and `claude-opus-5-5`.

The request is a single user message. Its `content` list starts with an image block holding the base64-encoded file and ends with a text block holding the instruction. Because the file is a .jpeg, `media_type` is `"image/jpeg"`. A .jpg file takes that same value in the recipe, and a .png file takes `"image/png"`.

```python
import base64
from anthropic import Anthropic

client = Anthropic()
MODEL_NAME = "claude-opus-5-5"

with open("org_chart.jpeg", "rb") as image_file:
    base64_string = base64.b64encode(image_file.read()).decode("utf-8")

message_list = [{"role": "user", "content": [
    {"type": "image",
     "source": {"type": "base64", "media_type": "image/jpeg", "data": base64_string}},
    {"type": "text",
     "text": "Turn this org chart into JSON indicating who reports to who. Only output the JSON and nothing else."},
]}]

response = client.messages.create(model=MODEL_NAME, max_tokens=2048, messages=message_list)
print("".join(block.text for block in response.content if block.type == "text"))
```

The call passes three arguments to `client.messages.create`: the model, a `max_tokens` of 2048, and the message list.

The recorded output nested people through `directReports` arrays. A top-level `"President"` key held John Smith, and each person below him had a `name` and a `title`. One of the three vice president branches looked like this:

```json
{
  "name": "Susan Jones",
  "title": "VP Marketing",
  "directReports": [
    {"name": "Alice Johnson", "title": "Manager"},
    {"name": "Tim Moore", "title": "Manager"}
  ]
}
```